Two JSON objects can sit in one Claude Sonnet 5.5 reply, because the model occasionally writes a draft before its final answer when JSON is requested in the prompt. Cutting from the first `{` to the last `}` would grab both. A safer scan reads only `text` blocks, fails responses that stopped with `stop_reason` `"max_tokens"`, attempts a parse wherever `{` or `[` appears, and resumes after each parsed value so inner values are skipped. Whatever parsed most recently is kept, which is why the method is called parsing the last JSON value.